A team lead wants every investigation to start from a fresh working document in Datadog that shows the last hour of data. First he wants to see which templates and documents already exist.

These documents are notebooks, each made of cells. The endpoint reference in the `datadog-api` skill of Anthropic's claude-tag-plugins repository says `GET /api/v1/notebooks` lists them, with the parameters `author_handle`, `query`, `is_template`, `type`, `count` and `start`. `GET /api/v1/notebooks/{id}` returns one notebook with all its cells.

To create one he sends `POST /api/v1/notebooks` with a body wrapped in `data`, `type` and `attributes`:

```
{"data":{"type":"notebooks","attributes":{"name","cells":[...],"time":{"live_span":"1h"}}}}
```

The attributes hold the notebook's `name`, its `cells` and its `time`, which in this example has a `live_span` of `1h`.